A technical writer publishes eight Markdown guides from Claude Code as artifacts, and colleagues sometimes republish them from their own sessions. She wants one session to keep track of all eight, and she would like the guides to read as finished documents.

Claude Code 2.1.271, released on September 14, 2026, helped with both goals. Artifact watching, in which a session watches published artifacts for republishes made elsewhere, went from 5 artifacts at once to 10. Her eight guides fit in a single session, though an eleventh would exceed the limit.

The same release changed how Markdown files published as artifacts appear. They render as styled document pages with a title header, document typography and syntax-highlighted code, so she can publish the Markdown files directly and get that presentation.